**I expected the Google managed offering to lag behind the Anthropic managed one on Google Cloud. Does it get fewer models for async tools?**

It doesn't. Claude Models on Google Cloud (Google managed) and Claude Models on Google Cloud (Anthropic managed) support async tools on the Messages API for an identical set of 14 models. Async tools let Claude keep working while a slow tool call stays open. The set matches the Claude API and Microsoft Foundry (hosted on Anthropic):

- Claude Opus 4.8, 5, 5.5 and 5.6
- Claude Sonnet 5, 5.5 and 5.6
- Claude Haiku 5.5
- Claude Fable 5, 5.1 and 5.2
- Claude Mythos 5, 5.1 and 5.2

Choosing between the two Google Cloud offerings therefore doesn't change which models can use async tools.